Lena edits training videos for a logistics company. A colleague's Linux bot left her unprocessed picture and sound from a Zoom workshop, and she wants ordinary video and audio files, ideally one file holding both.

The Zoom Meeting SDK Linux reference, part of the partner-built Zoom plugin in anthropics/knowledge-work-plugins, does this with FFmpeg. The raw YUV and PCM files have no headers, so every input carries its format flags:

```bash
# Convert YUV to MP4
ffmpeg -video_size 640x360 -pixel_format yuv420p -f rawvideo -i video.yuv -c:v libx264 output.mp4

# Convert PCM to WAV
ffmpeg -f s16le -ar 32000 -ac 1 -i audio.pcm output.wav

# Combine video + audio into MP4
ffmpeg -video_size 640x360 -pixel_format yuv420p -f rawvideo -i video.yuv \
       -f s16le -ar 32000 -ac 1 -i audio.pcm \
       -c:v libx264 -c:a aac -shortest output.mp4
```

The third command suits Lena: it passes both raw inputs with their flags, then adds `-c:v libx264 -c:a aac -shortest output.mp4` to produce a single MP4.